All 25-35 chart images and their index travel as a single archive named for the company and the date. The index, `chart_index.txt`, records each chart with its description and category. Building this zip file is the last step of Task 4 in Anthropic's initiating-coverage skill, part of the `anthropics/financial-services` repository, and a shortened view of its layout looks like this:

```
[Company]_Charts_[Date].zip
├── chart_01_stock_price_performance.png
├── ... (all 25-35 chart files)
└── chart_index.txt
```